**An MCP tool result comes back as an error naming a file**

An agent built with the Claude Agent SDK may receive an error message containing a file path in place of a Model Context Protocol (MCP) tool's output, even though the call succeeded. Claude Code has written the output to that file, and the agent can retrieve it piece by piece. One trigger is a successful, image-free result exceeding 25,000 tokens. That threshold is part of the MCP output limits, which the SDK shares with Claude Code.